"Meeting does not exist" (Error 3001 or 3610) is how the Zoom Meeting SDK for Web rejects a meeting number that appears valid. The Zoom plugin's troubleshooting guide, in Anthropic's knowledge-work-plugins repository, pairs three causes with fixes. If the number is wrong, check for typos and use the 9-11 digit number, not the Meeting ID from the API. If the meeting was deleted or has expired, create a new meeting. If the meeting has not started yet, wait for the host or enable "join before host".